Site foremen at a construction firm can press "refresh now" to get the materials-delivery summary that an agent otherwise writes each evening. The developer logs those button presses in a separate table, just to tell on-demand jobs from timed ones later.

Claude Managed Agents (beta) already marks the difference. The button can call RunDeployment on the scheduled deployment, the object that runs the agent on a cron schedule:

```
POST /v1/deployments/{deployment_id}/run
```

A run triggered this way starts immediately and has `trigger_context.type` set to `"manual"`. It also writes a `deployment_run` record (a `drun_` ID), just as a scheduled trigger does, carrying either the created `session_id` or an `error.type`. Listing with `GET /v1/deployment_runs?deployment_id=...` therefore covers evening firings and button presses alike. Both endpoints require the `anthropic-beta: managed-agents-2026-04-01` header.